A wealth adviser already uses a chatbot to draft emails, prompting it step by step. She keeps hearing about a newer kind of tool and asks how it differs, given that her clients' information is scattered across programs that don't talk to each other.

Anthropic's article "Building AI agents for financial services" describes AI agents as autonomous systems that handle long-running, context-heavy tasks with minimal, if any, intervention. They replace generative AI tools that depend on constant human input and oversight. The article says this suits financial services because data there often lives in fragmented systems, which makes a customer's complete financial health harder to see. Agents can ingest information from multiple unrelated sources and process several kinds of data, including transaction records, market data and regulatory documents, then act within existing financial workflows.